**How do I get Stripe webhooks to a service on my laptop without putting it on the public internet?**

The `receive-webhooks` skill in the Ngrok Agent Skills plugin, available in the Claude marketplace, is meant for this case. It receives inbound webhooks, verifies them, and delivers them to a local or private service without exposing that service to the public internet. Stripe is one of the example providers that the plugin's listing names, along with GitHub, Twilio, Slack and Shopify. This differs from the plugin's `expose-localhost` skill, whose job is to expose a local service to the public internet.